**Runbook: preparing a build server for PHP services that call Claude**

This runbook covers dependencies and secrets for services built on Anthropic's official PHP SDK.

**Step 1. Install the base packages.** The install command lists Guzzle next to the SDK:

```bash
composer require "anthropic-ai/sdk" "guzzlehttp/guzzle"
```

**Step 2. Identify the platform and add what its client needs.**

| Platform | Client class | Extra package | Credential |
|---|---|---|---|
| Claude API | `Anthropic\Client` | | `ANTHROPIC_API_KEY`, or another configured credential such as an `ant auth login` profile |
| Amazon Bedrock | `Anthropic\Bedrock\MantleClient` | `aws/aws-sdk-php`, needed to read the credentials | AWS credentials from the environment |
| Microsoft Foundry | `Foundry\Client` | | `ANTHROPIC_FOUNDRY_API_KEY` |
| Google Vertex AI | `Vertex\Client` | `google/auth` | See step 4 for construction |

**Step 3. For Bedrock services, check the model generation before fixing the SDK version.** Releases from 1.0.0 onward send API version `2026-10-21`, and Bedrock accepts that version for Claude 4.7 and later only. A service that calls an older model on Bedrock stays on the 0.x line:

```bash
composer require "anthropic-ai/sdk:^0.61"
```

**Step 4. For Vertex AI services, confirm how the client is built.** Run `composer require google/auth`, then search the code for `new Vertex\Client(`. That expression cannot work, as the constructor is private. The working form goes through a static factory method:

```php
use Anthropic\Vertex;

$client = Vertex\Client::fromEnvironment(
    region: 'global',
    projectId: 'my-project-id',
);
```

**Step 5. Match each secret to its client.** A Foundry service given only `ANTHROPIC_API_KEY` is missing the variable that `Foundry\Client` reads its key from.